Nobody on the team building a screenwriting assistant meant to edit old messages. Yet comparing two consecutive requests to Claude Fable 5.1 shows dozens of tiny differences: a collapsed double space, a number printed another way, a missing trailing newline. The app loads each conversation into its own scene and dialogue classes, then rebuilds the messages from them.

The Claude API names this pattern `reserialized` (kind `blocks_modified`). Preserved thinking requires the history before a replayed `thinking` block to be unchanged, and a lossy round trip through an app's message model alters interior whitespace, number formatting, keys and trimmed text across many block types. Likely culprits are `from_dict`/`to_dict`, JSON re-encoding of history and `.strip()` on content. The remedy is to persist the wire JSON, meaning the messages as they were sent and received, and replay that. Messages should never be rebuilt from domain objects.